Meta Ads Skills - Automations.app appears in the Claude marketplace under two categories, Marketing and APIs. Its developer tier is Verified. The marketplace explains the tier this way: "Verified plugins come from developers whose identity Anthropic has verified." The developer in this case is Automations.app, which made the plugin's twelve skills for cross-platform Meta advertising.